The Anthropic C# SDK's contributor guide (CLAUDE.md in anthropics/anthropic-sdk-csharp) names "Inferring capabilities from model IDs" as a common mistake. SDK code should not branch on model-name lists or prefixes, since these go stale on the next launch and fail to match Bedrock, Vertex and Foundry spellings or custom deployment names. The alternatives are an explicit option or simply sending the request. Two exact-match tables, both mirrored verbatim from the other SDKs, are accepted precedents: the one behind the thinking-enabled deprecation warning and the one holding the non-streaming token limits.